The same dated string turns up in two functions of an onboarding module at a telecom ticket-triage vendor, and a maintainer suspects a copy-paste slip. The vendor serves Claude to carriers through Amazon Bedrock.

Both uses are intended. `efs_edc_20261119` is the policy name for Enterprise Frontier Safeguards (EFS) platform onboarding. It first selects Anthropic's newest eligibility list, then keys the attestation that the carrier is on that list. With the Python SDK's beta methods:

```python
import anthropic

client = anthropic.Anthropic()

page = client.beta.user_profiles.eligibility_lists.list(
    policy="efs_edc_20261119",
    limit=1,
)

profile = client.beta.user_profiles.create(
    name="Example Co",
    policy_attestations={
        "efs_edc_20261119": {
            "type": "list",
            "eligibility_list_id": "elst_011CZkZEw1jJdr7oATSiWoB2",
        },
    },
    betas=["platform-efs-attestation-2026-11-05"],
)
```

The first call returns a list ID starting with `elst_`, and that ID is what belongs in `eligibility_list_id` in the second. Between the calls, the vendor downloads the list and looks for the carrier in it.